On Oskar's large monorepo, the language server in his Claude Code plugin sometimes hangs at launch and never finishes starting. He wants it cut off after half a minute.

The field for this is `startupTimeout`, an optional part of a server config under `lspServers` in the plugin manifest, `.claude-plugin/plugin.json`. It takes a positive integer: the milliseconds to wait for the server to answer the initialize request. Left unset, Claude Code waits until the server answers. Once it is set, Claude Code stops a server that goes over the limit.

```json
{
  "lspServers": {
    "go": {
      "command": "gopls",
      "args": ["serve"],
      "extensionToLanguage": { ".go": "go" },
      "startupTimeout": 30000
    }
  }
}
```

A healthy but slow server would be stopped too, so the number should allow for normal startup. Whether the server restarts after the timeout depends on `restartOnCrash`, which defaults to `true`.